**Q: Claude for Government Desktop: where do chats live, and where does the model run?**

They are in two different places. Conversation history in Claude for Government Desktop is stored locally, on the agency-managed device. Inference, meaning the step in which the model processes a request and produces its response, runs inside a FedRAMP High authorized environment. On the related matter of feature timing, Anthropic says that agencies get new capabilities on the same cadence as its commercial users. Anthropic described this arrangement on July 7, 2026, when Claude Code and Claude Cowork entered public beta in Claude for Government Desktop.